An agent on Claude Haiku 4.5 with thinking enabled may see `cache_creation_input_tokens` spike whenever an ordinary user message follows a run of tool use. The Claude API is rewriting cache because that message caused earlier cached thinking blocks to be stripped, and all messages past the first removed block no longer match. Earlier Haiku models behave the same way, as do Opus versions older than 4.5 and Sonnet versions older than 4.6.